At a small logistics startup, Ingrid's alert feed mixes real alarms, repeats and lunch plans, and nobody has time to sort it.

The claude-tag-oncall plugin for @Claude Tag has Claude pick up alerts in Slack without anyone asking. Claude first judges whether a new post is an alert or incident, and leaves ordinary chat alone. For an alert, the plugin has it dedup against a recent thread for the same alert: re-notifications and twin alerts off the same event are routed to the live thread with a one-line pointer. Flapping alerts are noted without being chased. If humans are already on it, Claude stands down; otherwise it runs the first pass.

Should Ingrid's team want a channel or an alert left alone, they say so, and the exception is recorded in the oncall memory, the workspace's shared oncall notes.